Nothing changed in Aiko's code overnight, yet this morning users of her tutoring marketplace can't finish connecting Zoom. The failure happens while the one-time authorization code is being created, and she suspects the fault lies outside her app.

The Zoom plugin, a partner-built Claude plugin for debugging Zoom integrations, lists this as OAuth error 4732, "Creating authorization code error." Its error reference says the lookup service may be down. It adds that ELK logs usually show an Internal Server error like this:

```
/lookup/v1/indexes POST 5005
```

The reference offers two routes. Aiko can contact her DNS lookup service provider to verify the server status, or she can contact Zoom for further support. The outage is given as a possible cause, not a certain one.